Searching Slack, Microsoft 365 and custom connectors from a single place is something every member of a Claude Team plan organization is set up for automatically. The search runs in a dedicated project whose instructions are already configured and optimized for searching. This capability for unified knowledge access goes by the name enterprise search.